With a small training budget and many departments asking for access to an AI assistant, a chief of staff at a relief organization has to guess which groups will use it most. He looks for a peer that has already found out.

Prosper Global, a global humanitarian organization, ran a 13-team pilot of Claude. In Anthropic's "Claude for Nonprofits" Q&A, Nayid Orozco, who runs the deployment as AI Solutions and Delivery Manager, named the two heaviest users: the Community Accountability team and the monitoring, evaluation, and learning (MEL) team.

Orozco described MEL as the cornerstone for measuring the effectiveness and outcomes of Prosper Global's programs, and as core to understanding whether the organization is improving people's lives. The chief of staff can treat those two functions as a starting point for his own list, while remembering that this is one organization's account of its own usage.